Students on a programming-course website click "repair my project" and watch a progress bar until the fix arrives. The site's developer is considering having Claude Opus 5.5 check its plan with a second model, and worries about longer waits. On Claude Platform this is an advisor pairing: an executor model carries out the task and consults an advisor model.

Anthropic measured a Claude Opus 5.5 executor with a Claude Fable 5.1 advisor on its internal agentic-coding benchmark. The latency cost was the consultations themselves, about one or two additional frontier-model calls per task. Each of those calls sits on the task's critical path, so its duration adds to the time before the task finishes. For the course site, the developer should time tasks with and without the advisor and expect the wait to include those extra calls.